**`created_at` and `badge_issued_at` in a `BetaAcademyEnrollment`**

`created_at` and `badge_issued_at` are RFC 3339 timestamps on the `BetaAcademyEnrollment` object, which records a member's progress in one Claude Academy course. `created_at` is when the member first enrolled. `badge_issued_at` is when the member's badge for the course was issued, and it is null while the member has no badge. The object comes from the Claude API's beta List Academy Enrollments endpoint, which only Claude Enterprise organizations can use. Claude Platform (Claude Console) organizations and those with HIPAA readiness enabled are excluded.

```json
{
  "badge_issued_at": "2026-12-08T18:04:10Z",
  "created_at": "2026-12-03T16:20:00Z"
}
```